Austin Lau, growth marketing lead at Anthropic, called making Claude ask questions before it starts "the single most useful habit I've built" with Claude Cowork. In his June 3, 2026 article he suggested adding this line to the prompt: "Before we begin, repeat my ask back to me so we're aligned, then ask me as many clarifying questions as you have." It is the last of his five steps for a first Claude Cowork session.